**Q: If I paste my key into `.env` in agent-sdk-workshop and then commit my changes, do I need to add ignore rules first?**

The repo already has them. The `.gitignore` in anthropics/agent-sdk-workshop, the workshop repo for the Python Claude Agent SDK, covers these three entries:

```
.env
memory_store.json
__pycache__/
```

`.env` is the file you create with `cp .env.example .env`, and it's where your key goes. `ANTHROPIC_API_KEY` is the only external API key the repo uses. Make sure the key lands in `.env` itself and not in `.env.example`. Editing the example file by mistake is one of the setup issues that `./workshop check` catches, along with a missing key and the wrong Python version.